**Grouping keywords by intent**

Sorting a set of keywords into groups by intent, and matching them to content types, is one of the search engine optimization jobs that the SearchFit SEO plugin claims to handle in Claude Code. The user supplies the keywords as a comma-separated list along with the command. In the plugin's listing on the Claude plugin marketplace, that command is named `/keyword-cluster`:

```
/keyword-cluster
```